**We'd like to run fixed-budget thinking and adaptive thinking side by side on one model before migrating. Where is that possible?**

Three models take both: Claude Mythos Preview, Claude Opus 4.6, and Claude Sonnet 4.6. On any of them you can send one request with extended thinking (thinking type `"enabled"` plus `budget_tokens`) and another with adaptive thinking, then compare results.

Extended thinking is marked deprecated on Claude Opus 4.6 and Claude Sonnet 4.6, so treat the fixed-budget run as your baseline for leaving it. The comparison can't be done on Claude Opus 4.5 or Claude Haiku 4.5, which lack adaptive thinking. It also fails on models that don't support extended thinking, where `"enabled"` returns a 400 error.